**Timestamps and paths in upload names**

Generating names such as `log 12:30.txt` or `C:\data\sales.csv` for uploads to the Claude API leads to a 400 response, because colons and backslashes are forbidden. So are `/`, `<`, `>`, `"`, `|`, `?`, `*` and Unicode characters 0–31. Length matters too: anything shorter than 1 or longer than 255 characters is refused. Clean names before uploading, as files can't be renamed afterward. The Files API reports all of these cases as the invalid file name error.